A design agency has refreshed a client's visual identity, and the account manager wants the new imagery applied to the client's Zoom webinars by script. The agency's developer must check the current look, upload images, remove an old one and choose a default backdrop.

The Zoom plugin in Anthropic's knowledge-work-plugins repository lists the permissions in its reference to granular scopes, the OAuth strings paired with Zoom API endpoints. According to that reference, the webinar branding endpoints use these:

```
Get session branding             webinar:read:branding
Upload wallpaper                 webinar:write:branding_wallpaper
Delete wallpaper                 webinar:delete:branding_wallpaper
Upload a virtual background      webinar:write:branding_virtual_background
Set default virtual background   webinar:update:branding_virtual_background
```

Uploading a virtual background uses the `write` action, and making one the default uses `update`. Each of the five scopes is also listed with `:admin` and `:master` variants.